**Moving agreements forward in natural language**

Letting both legal staff and colleagues from other functions create agreements, review them and move them forward by using natural language is the goal of one integration with Claude. Its maker saw legal work as too often cut off from the wider business. The company is Docusign, which said that together with Anthropic it is bringing its platform directly into Claude.